The 1-hour TTL (time to live) in Claude prompt caching, set with `"cache_control": {"type": "ephemeral", "ttl": "1h"}`, makes a cache write cost 2× the base input price. Writing with the default 5-minute TTL costs 1.25×. In exchange for the higher price, the longer lifetime keeps entries alive across gaps in bursty traffic. The doubled write cost means that an entry needs more reads before it pays off.